# The persistent workflow in MCP SEP-2322: who must do what

SEP-2322, Multi Round-Trip Requests, is a Final Model Context Protocol proposal created 2026-02-03. It records the design as accepted, and the current MCP specification is authoritative for later changes. Its persistent workflow serves tools that keep state on the server. The tool call becomes a Task, which the client polls with `tasks/get`.

When a task cannot continue without more information, the server MAY report this by answering `tasks/get` with the state `input_required`. The status carries no questions. Those arrive through `tasks/result`, and while a task is in `input_required` the server MUST put an `inputRequests` field in that response. The field is a map of server-initiated requests, such as elicitations.

The client has a matching obligation. On seeing `input_required` from `tasks/get`, it MUST call `tasks/result` to fetch the input requests. It SHOULD then build the results of those requests, for example by prompting the user, and deliver them with `tasks/input_response`. Answering is not compulsory: a client MAY decide not to fulfill the requests, and it can then cancel the task.

Because `tasks/result` serves both purposes, `resultType` tells the two outcomes apart. The value `"input_required"` comes with `inputRequests`. A finished task returns `"complete"` together with `isError`, the `content` array and `_meta` naming the task:

```json
{
  "id": 6,
  "jsonrpc": "2.0",
  "result": {
    "resultType": "complete",
    "isError": false,
    "content": [{ "type": "text", "text": "Echo: Hello World!" }],
    "_meta": {
      "io.modelcontextprotocol/related-task": {
        "taskId": "echo_dc792e24-01b5-4c0a-abcb-0559848ca3c5"
      }
    }
  }
}
```